**Q: Zoom Phone: how do I change one setting on a site?**

Use the path `/phone/sites/{siteId}/settings/{settingType}`, where `{siteId}` identifies the site and `{settingType}` identifies the kind of setting. The Zoom Phone API reference in the partner-built Zoom plugin (anthropics/knowledge-work-plugins) lists four methods on that path, each with its own operation ID. To change a setting, send `PATCH`, which is `updateSiteSetting`. `GET` reads a phone site setting (`getSiteSettingForType`), `POST` adds a site setting (`addSiteSetting`) and `DELETE` removes one (`deleteSiteSetting`).

```
PATCH https://api.zoom.us/v2/phone/sites/{siteId}/settings/{settingType}
```

Scope names are defined per operation, so the reference advises checking the Zoom API Hub operation page for the exact scopes before you implement the call.